**Q: I'm hand-rolling JSON-RPC messages to test my MCP server. What would a full request for the template list look like on version 2026-07-28? I can't tell what belongs in `params`.**

This is a complete `resources/templates/list` request for Model Context Protocol 2026-07-28:

```json
{
  "jsonrpc": "2.0",
  "id": "list-resource-templates-example",
  "method": "resources/templates/list",
  "params": {
    "_meta": {
      "io.modelcontextprotocol/protocolVersion": "2026-07-28",
      "io.modelcontextprotocol/clientInfo": {
        "name": "ExampleClient",
        "version": "1.0.0"
      },
      "io.modelcontextprotocol/clientCapabilities": {}
    }
  }
}
```

Here `params` holds only a `_meta` object with three keys. `io.modelcontextprotocol/protocolVersion` is set to `"2026-07-28"`, `io.modelcontextprotocol/clientInfo` gives the client's `name` and `version`, and `io.modelcontextprotocol/clientCapabilities` is an empty object. The message is a `ListResourceTemplatesRequest`, which a client sends to get the server's resource templates.